**Plugin contents that rule out `contained`**

Frontmatter can pre-approve tools through `allowed-tools` in a Plugin's skills, commands, or other Markdown files. An empty value, or one listing only `AskUserQuestion`, `TodoWrite`, and `ToolSearch`, does not raise the version's classification; any other value does. So does declaring settings, a language server, a monitor, a hook (every type, including one that posts to a URL), or a Claude Code workflow, which includes any file in a `workflows/` folder at the root. Unless the version is already `remote`, the Claude Enterprise Plugins API gives it the `reach` value `privileged`.